**Decision guide: shaping a Zapier build**

Four questions settle the shape of a Zapier build under the build-connector skill in Anthropic's small-business plugin.

**Must something happen while nobody is talking to Claude?**
If not, use on-demand actions, the default and what the skill says most scopes need. Claude calls actions exposed by Zapier's MCP server only when a skill runs, so nothing polls, nothing is scheduled, the owner's dashboard holds no Zap, and tasks are consumed only by real use. If so, a Zap is justified. A Zap is an automation standing on Zapier's side that runs and bills around the clock without Claude. It must be named in the consent step, carry a name that is still recognizable six months on (not "Zap 47"), and stay off until a test run passes.

**Does the app offer the action the scope needs?**
Being listed on Zapier is not enough. An app without the specific action is not a match, and Claude explains why and continues with `discovery.md`, section 3.

**Which actions should be used, and do they return the right fields?**
Select the one search or read action and the fewest write actions that deliver the defined scope, ignoring the rest of the app's offerings. Fields are checked first. A required field that the action doesn't return is a deviation to surface before the build, not after it.

**Does the owner hold more than one account for the app?**
When there are, say, two Slack workspaces, the answer is not to argue over the default. Each `execute_zapier_read_action` or `execute_zapier_write_action` call carries the `connection_id` of the account it should use.